Status codes from Set Workspace Rate Limits, part of Claude Platform's Rate Limits API, split as follows. A 400 means the request is invalid or the workspace is archived. Because the API checks the whole request before changing anything, one invalid entry fails it and no limit changes. A 404 means the workspace wasn't found, or `rate_limit_id` names a group that the workspace can't use.